**Filtering on 250 API keys**

Restricting a Claude usage report to 250 API keys takes at least three requests, since a filter list holds at most 100 values. The IDs deserve a check against the List API Keys endpoint or the Claude Console first. The legacy Usage and Cost API would have rejected an unknown key or workspace ID with an error. In the Usage and Cost Analytics API (beta) such an ID matches nothing, and so does a misspelled name in `models[]`.